**I just got the code-modernization plugin's progress pane to show up in Claude Code and there's a lot packed into it. Can you walk me through it from top to bottom?**

The early-access live progress pane is laid out in this order:

1. The system and the way it is being modernized.
2. The steps done.
3. What the code is made of and how much of it is done.
4. The map of the code.
5. The phases of the plan.
6. The modules built so far.
7. The **Next** command, with its buttons.
8. What needs attention.
9. The **Session** block, which shows what Claude is doing right now.